**Which JSON fields survive on output-discarding hook events in Claude Code**

Some Claude Code hooks print valid JSON and find that no exit code, whether 0, 1 or 2, makes it count. That happens on events built to throw hook output away. What continues to work there are fields that cause a side effect, `terminalSequence` being one. A developer meets this behavior with hooks attached to events such as `StopFailure`, one of the per-turn events.